`resolution` is the field of `setVideoParams` that sets the picture size of video delivered to a client of Zoom's `@zoom/rtms` SDK, which receives RTMS media from meetings, webinars and Video SDK sessions. It takes a code from 1 to 4, as documented in the partner-built Zoom plugin's RTMS SDK quickstart (anthropics/knowledge-work-plugins): 1 is SD (480p), 2 is HD (720p), 3 is FHD (1080p) and 4 is QHD (1440p).

```javascript
client.setVideoParams({
  contentType: 3,
  codec: 7,
  resolution: 2,     // HD (720p)
  fps: 25,
  dataOpt: 3
});
```